Dana, a sales representative, selects **Connect Claude account** so that her Claude account is linked while she uses Claude in Slack. The browser page refuses the connection, and Claude sends her a direct message: "This workspace is connected to a different Claude organization".

With Claude Tag, a Slack workspace is paired with a particular Claude organization. The refusal means the Claude account Dana tried to connect belongs to a different organization than the paired one. In her case, the browser was still signed in to an account from a side project.

She needs to connect an account from the organization that the workspace is paired with. Because the browser is signed in to another Claude account, she signs out at claude.ai first. Then she selects **Connect Claude account** again and uses her company account.